**Requests succeed, yet tokens and cache misses rise**

Higher output token use, lost prompt-cache hits and shifts in latency or quality can all appear on Claude API traffic that returns no errors. One explanation is dropped preserved thinking. Reasoning that was discarded may have to be redone, as often as each turn when the history is edited that often, and the cache is no longer valid from the earliest dropped block forward. The setting behind this is `prefix_mismatch_behavior: "drop_block"`, sent with the `thinking-binding-controls-2026-08-01` beta, which tolerates the edit without repairing it.